**Choosing a home organization for Claude user profiles**

Three cloud platforms that offer Claude keep user profiles somewhere else: Amazon Bedrock, Claude Models on Google Cloud (Google managed), and Microsoft Foundry. A user profile stands for an end customer, and its ID on a request attributes that request to the customer. For these three platforms, the profiles are created in an Anthropic organization on a different platform, most often the Claude API.

This arrangement gives a team two sets of credentials with separate jobs. The Anthropic organization's credentials manage user profiles and do nothing more in this setup. Requests to Claude continue to authenticate with the cloud platform's own credentials.

The location of the profiles is one of three things that a cloud platform determines. The other two are what must be linked to the organization first and where a request carries the ID.

Which organization should it be? For a company that uses any of the three platforms and also serves end customers on the Claude API, the answer is fixed: all profiles belong in the organization that already serves those customers on the Claude API. Two alternatives are ruled out. One is a new organization for each platform. The other is a separate organization that the company keeps for its own usage. Following the rule leaves each end customer with a single profile and a single ID that spans the Claude API and these platforms.

The choice deserves care because a linked cloud account or project cannot be unlinked by the company itself. The organization should therefore be settled before the first link is made. A company that offers zero data retention (ZDR) to its end customers has one more task before linking anything, which is to plan with its Anthropic account team how traffic will be separated.